# Code review: a bash script that disables a Claude API key

**Submitted code**

```bash
curl https://api.anthropic.com/v1/organizations/api_keys/$API_KEY_ID/disable \
    -X POST \
    -H 'Content-Length: 0' \
    -H 'anthropic-version: 2026-10-21' \
    -H "Authorization: Bearer $ANTHROPIC_API_KEY" > /dev/null
echo "Key disabled"
```

**What is correct.** The request matches the Claude API's Disable API Key endpoint. Its only path parameter, the string `api_key_id`, is filled from `$API_KEY_ID`. The call is a `POST` without a body, and `Content-Length: 0` reflects that. The `anthropic-version` header is optional for this endpoint, and sending `2026-10-21` is fine.

**What needs to change.** The script throws the response away and prints a success message whatever happened. This endpoint can fail with the general HTTP errors and with two codes of its own, `api_key_requester_unconfirmed` and `sandbox_egress_restricted`. Each of the two comes with HTTP status 403, and the code is found at `error.details.error_code` in the body that the script discards.

**Suggested revision**

```bash
curl https://api.anthropic.com/v1/organizations/api_keys/$API_KEY_ID/disable \
    -X POST \
    -H 'Content-Length: 0' \
    -H 'anthropic-version: 2026-10-21' \
    -H "Authorization: Bearer $ANTHROPIC_API_KEY" > response.json

code=$(jq -r '.error.details.error_code // empty' response.json)
if [ "$code" = "api_key_requester_unconfirmed" ]; then
  echo "Change refused; the same request can be sent again"
fi
cat response.json
```

The branch singles out `api_key_requester_unconfirmed` because an identical request can safely be resent after it. That code means the API could not confirm that the caller's organization sent the request, so it declined to change the key. Keeping `response.json` also helps if the error continues, since Anthropic support should then be given the `request_id` from the response.